**Checking one case without rerunning everything**

Tomás is rewording a SQL-review skill in his Claude Code plugin. After every small edit he has been running the whole test suite, although only one test matters to him right now.

By default `claude plugin eval` (Claude Code v2.1.269 or later) runs each case three times with the plugin and three times without it. These two sets of runs are called arms. To iterate on one case with fewer model calls, he can run a single arm once:

```bash
claude plugin eval . --case <case-name> --runs 1 --ablation none
```

`<case-name>` is one of the directory names under the plugin's `evals/` folder.

One run gives a noisy result, so a pass or a fail here is only a hint. Before Tomás trusts a change, he should confirm it at the default three runs.